A team with little experience negotiating data processing agreements (DPAs) has positions that are starting points, not settled ones, and its practice profile should show that. Filling the DPA playbook with generic positions is listed as a failure mode. In that situation the marker below goes into the config CLAUDE.md, as the cold-start-interview skill of Anthropic's privacy-legal plugin in claude-for-legal directs Claude.

```
[POSITIONS UNTESTED — this team hasn't negotiated many DPAs yet. Treat as starting points, not settled positions.]
```